One transposed letter in a hostname can look like a network outage. A developer at a dog-grooming appointment app suspected the firewall when the `check-mail` command on her self-hosted Claude Managed Agents server printed an error containing `lookup`. That word belongs to a group of three, along with `i/o timeout` and `connection refused`, and they appear in the server log as well as in `check-mail` output.

All three call for the same checks. She first reads the values of `mail.host` and `mail.port`, the settings that give the mail server's name and port. She then confirms that the Managed Agents server can reach that host and port directly. Here `mail.host` read `smpt.example.com` instead of `smtp.example.com`. She corrects the spelling and restarts the server.